Rule 1 of the tenant-scope rules in Anthropic's Small Business plugin says that a document store (Google Drive, M365, Notion, Dropbox) is an input for the owner's own files only. Claude is told to confirm ownership before the first read. Either of two checks satisfies it: the connected account's email domain or display name matches the `## Business context` block, which holds the business name and website domain, or the owner has named the folder or file in the current session.